Commuters reading a personalized news digest lose signal whenever the train enters a tunnel, leaving a summary frozen mid-sentence. The developer's stopgap resends the request, which produces the digest twice.

With Claude Managed Agents (beta, header `managed-agents-2026-04-01`), resending is unnecessary. The frozen text came from event deltas, the live preview fragments of a reply, and those are not replayed after a drop. Recovery takes two steps: reopen the stream, and list the session's event history.

```
GET /v1/sessions/{session_id}/events/stream?event_deltas%5B%5D=agent.message
GET /v1/sessions/{session_id}/events
```

The history contains any buffered events emitted while the phone was offline, including the `agent.message` that the preview was waiting for. That event holds the complete summary and is the authoritative record, so the app swaps it in for the partial text. The reopened connection gets no deltas for a model request that was already in flight.